Chloe supports an agent that helps a theatre company plan rehearsals. To follow how its stored notes change, she has been copying them into dated text files by hand every Friday.

The Anthropic Python SDK offers beta memory versions, a resource nested under memory stores, at `client.beta.memory_stores.memory_versions`. Two methods read them:

```python
versions = client.beta.memory_stores.memory_versions.list(memory_store_id, **params)
version = client.beta.memory_stores.memory_versions.retrieve(
    memory_version_id, memory_store_id=memory_store_id, **params
)
```

`list` sends GET /v1/memory_stores/{memory_store_id}/memory_versions and returns `SyncPageCursor[BetaManagedAgentsMemoryVersion]`. `retrieve` sends GET /v1/memory_stores/{memory_store_id}/memory_versions/{memory_version_id} and returns one `BetaManagedAgentsMemoryVersion`. The store's ID changes position between them: it is the first argument of `list` but keyword-only in `retrieve`. Both paths hang off the store rather than off an individual memory.